**Pointing a CLI follow-up at the right Claude Code cloud session**

Sending a message to a Claude Code cloud session from the terminal requires telling the CLI which session you mean. If the session's address is at hand, pass the `claude.ai/code/<id>` URL; the scheme and query string may be included or left off. A bare identifier, for example `session_...` or `cse_...`, works as well.

```bash
claude -p "your message" --cloud session_01HJKLMNOPQRSTUVWXYZ
```

The identifier is available in the claude.ai/code sidebar: hovering over a session reveals its **⋯** menu, where the option is **Copy > Session ID**.